List chats, filtered by project, is the first step in clearing the 409 that the Compliance API (Claude Enterprise only) returns when a classic project, one that bundles chats, still has chats attached.

```
GET /v1/compliance/apps/chats?user_ids[]={user_id}&project_ids[]={project_id}
DELETE /v1/compliance/apps/chats/{claude_chat_id}
```

The `project_ids[]` filter requires at least one `user_ids[]` value, and List organization users supplies those IDs. Delete each chat found, or move it out of the project in claude.ai, then retry the project delete.